`maxRetries` is the request option that configures or disables retries in the Anthropic PHP SDK for the Claude API. Set on the `Client` constructor, it becomes the default for all requests, and `0` turns retries off. Passed to a single call, it applies to that request only.

```php
use Anthropic\Messages\Model;
use Anthropic\RequestOptions;

$client = new Client(requestOptions: RequestOptions::with(maxRetries: 0));

$result = $client->messages->create(
    maxTokens: 1024,
    messages: [['role' => 'user', 'content' => 'Hello, Claude']],
    model: Model::CLAUDE_OPUS_5_6,
    requestOptions: RequestOptions::with(maxRetries: 5),
);
```